An intern at a photo-printing service gets a new API key for an experiment, in the same workspace as the production order assistant. To the lead developer's surprise, a session created with that key can use the saved logins of a real shop manager.

This is how vaults in Claude Managed Agents (beta, header `managed-agents-2026-04-01`) are scoped. A vault collects the credentials associated with one end user, but vaults and credentials belong to the workspace. Any API key with access to that workspace can reference them when creating a session, whichever key created them.

The lead developer should therefore treat every key with workspace access as able to start sessions with every vault in it. When access has to be revoked, the way to do it is deletion: delete an individual credential, or delete the vault that holds it.